**The `/debug-zoom` Skill in the Zoom Plugin for Claude**

The Zoom plugin is a partner-built Claude plugin for planning, building and debugging Zoom integrations. It is kept in the GitHub repository anthropics/knowledge-work-plugins. Its slash workflows are commands, implemented as skills, that a user starts by typing a name after a slash. One of them is `/debug-zoom`, defined in `partner-built/zoom-plugin/skills/debug-zoom/SKILL.md`.

The purpose of `/debug-zoom` is to debug a Zoom integration that has broken. It works by isolating the point of failure and then routing the user into the right Zoom references, so that nobody has to wander through the entire Zoom docs set. The skill's description names the situation that it is meant for: auth, API, webhook, SDK or MCP behavior is failing, and the user needs a ranked hypothesis list plus verification steps. MCP appears in that list alongside the others, and the plugin itself bundles Zoom MCP connectors, defined in its `.mcp.json` file.

Isolation begins with the first step of the workflow, which tells Claude to identify the failing layer. Six layers are named:

- auth
- API request
- webhook
- SDK init
- media/session behavior
- MCP transport

This list is finer than the five areas in the description, because it names both SDK init and media/session behavior.

Three other skills are listed as related to `/debug-zoom`: `debug-zoom-integration`, `setup-zoom-oauth` and `design-mcp-workflow`. The plugin's README describes the `/setup-zoom-oauth` workflow as the way to choose the auth model, scopes and redirect flow for a Zoom app.